**Frequently Asked Questions: Claude Haiku 5.5 Behind a Support-Ticket Router**

*Is Claude Haiku 5.5 a sensible model for sorting incoming tickets?*
Yes. It is the current Haiku model on the Claude API and follows Claude Haiku 4.5. It is fast and inexpensive, and it is meant for work with many requests and tight latency needs. Routing is one such job, alongside classification, extraction and sub-agent tasks (subtasks delegated by another agent).

*Do I have to turn thinking on?*
No. Thinking, the reasoning the model does before answering, is active by default. Adaptive thinking is the only thinking mode Claude Haiku 5.5 supports.

*Can I switch thinking off for simple tickets?*
You can send `thinking: {type: "disabled"}`, but Claude Haiku 5.5 accepts it only when `effort` is `high` or lower. The `effort` parameter spans `low` through `max`, and its default of `medium` is within that limit.

*Why can't I see how the model chose a queue?*
Claude Haiku 5.5 leaves thinking text out of responses unless you ask for it. Setting `display: "summarized"` returns summaries of the thinking.

*A ticket came back with no routing label. What happened?*
Look at `stop_reason`. The safety classifiers on Claude Haiku 5.5 can end a response with `stop_reason: "refusal"`. This model has no server-side fallback, so the router itself has to decide what to do with a refused ticket, for example by placing it in a manual queue.

*Could the same model also operate our ticketing screen?*
For computer use on the Claude API or Google Cloud, Claude Haiku 5.5 requires the `computer_toolset_20260801` toolset. Computer-use code written for Claude Haiku 4.5 has to be updated for it.